The sandbox runtime for Claude Code (`@anthropic-ai/sandbox-runtime`, a beta research preview) has different prerequisites by platform. On Linux and WSL2 it requires `bubblewrap` and `socat`, the packages the built-in Bash sandbox also uses, and additionally `ripgrep`. Claude Code bundles `ripgrep`, but the standalone runtime looks for it on your PATH, so install it with your distribution's package manager. On macOS nothing extra is required, since the runtime uses the built-in Seatbelt sandbox.